**How does `cmek_not_ruled_out` differ from `cmek_operation_unsupported`? Does it block less?**

Both block the same changes in the Claude Tag API (beta, Claude Enterprise organizations only): adding repositories or plugins, and adding or updating credentials or domain entries. Both have status `400`.

The difference is the organization's situation. `cmek_operation_unsupported` means that it uses customer-managed encryption keys (CMEK). `cmek_not_ruled_out` is wider: the organization uses CMEK, is approved for it, or has a setup in which Anthropic can't rule it out. Its messages say "may use", for example:

```text
this API stores no {credential or domain} for an organization that may use customer-managed encryption keys
```

With either code, ask your Anthropic account team what your organization can change.